**Q: Auto-fix pull requests already shows as off, but my Cowork project threads keep reacting to PR activity. How do I make them wait until I ask?**

The switch can be misleading if you've never used it: it can show as off while threads still follow their pull requests. In Claude Desktop, open **Settings**, choose **Claude Code**, turn **Auto-fix pull requests** on, and then turn it off again. With the switch off, a thread follows a pull request only when you ask. Pull requests that a thread already follows stay followed until you ask Claude to stop. All of this applies where your organization deploys Claude Desktop with its own model provider, has the project coordinator on, and has set up the GitHub connector.